An animation studio's agent on Claude Sonnet 5.5 adjusts a scene, waits for the render, and reviews it. Each cycle includes a wait, from 6 minutes for previews to 45 for finals. A timer pings the API throughout so the scene notes stay stored.

Those pings are keep-alive requests refreshing the 5-minute prompt cache, and for this pattern the Claude API's 1-hour cache duration is the better choice. Anthropic compared each keep-alive session with the same run's 1-hour session on its triage job, with a pause before every turn on Claude Sonnet 5.5. Keep-alive cost from about the same to 10% more at 6-minute pauses, from about the same to 16% more at 20 minutes, and 64% to 80% more at 45 minutes. Samples are small: three sessions per cell, two for the 6-minute figures. The 45-minute gap is large enough to justify removing the timer.